**Member-made skills versus skills served by connectors**

Skills can come from members who upload or create them in Claude, or from connectors that serve them, and a Claude organization's effective settings track the two sources separately. The Claude Compliance API returns both from `GET /v1/compliance/organizations/{organization_id}/settings`. Use of connector-served skills is reported by `skills_over_mcp_enabled`. Uploading or creating skills and plugins ("User-created skills") is reported by `user_skill_creation_enabled`, which has no bearing on Claude Code skills and plugins kept on a member's computer.